Devon, who owns a parks department's organization in Claude for Government, wants directory groups to set his staff's access. A colleague told him to open a tab in the organization admin portal, but it isn't in his navigation.

The **Group mappings** tab appears only when automatic directory provisioning (SCIM) has been set up for the tenant. A missing tab means the tenant administrator has not connected a directory, so that is the person Devon needs to ask.

A second symptom has a different fix. If the tab shows up but no groups have appeared at all, Devon should ask the tenant administrator to assign groups to the Claude for Government application in the identity provider and then run a provisioning sync. After that he can map groups to seat tiers (models and usage limits) and roles (admin portal access).